The web fetch tool is available on the Claude API at no additional cost. It retrieves the full content of webpages and PDF documents for Claude, and using it adds no charge beyond standard token costs. What you pay for is the fetched content that becomes part of the conversation context, billed as tokens at standard rates.